Claude Sonnet 5, called through the Claude API with the model ID `claude-sonnet-5`, launched on June 30, 2026 as the next generation of Anthropic's Sonnet model family. Its launch price was $2 / $10 USD per MTok (million tokens). That figure was introductory at first and was made the standard price on August 10, 2026. The model has a 1M token context window and can produce up to 128k output tokens.